# Briefing: the documents and templates around the chat-sdk research analyst

The Chat SDK × Claude Managed Agents quickstart (`managed-agents/chat-sdk` in anthropics/claude-quickstarts) points to different material for setup, porting, hosting and Slack.

**Setup: `skill.md`.** With Node 22.9 or later installed and Anthropic auth in place (an API key, or one run of `ant auth login`), a single prompt in the project directory has Claude read `skill.md` and drive the entire setup:

```bash
claude "walk me through setting up the Chat SDK and Claude Managed Agents"
```

**Porting: the adapter docs and `src/bot.ts`.** Moving the analyst to another chat surface means swapping a few lines in `src/bot.ts`. The platform's app is set up first, following chat-sdk.dev/adapters, and then the notes titled "Two held streams, no webhooks" in `skill.md` apply. Design notes are split between `CLAUDE.md` and `skill.md`.

**Hosting on Vercel: the Services guide.** "Build Claude Managed Agents with Vercel Services" treats the deploy end to end. It places the page and the API as two services within one project, adds `vercel.json` rewrites for `/api/*`, gives the function max duration that a held response needs, and covers the `server.ts` and Vite config missing from the quickstart repo.

**Slack: `vercel-labs/cma-chat-sdk`.** This template is the same analyst on Slack, deployable with Vercel. Its flow helps create a Slack app and Redis store, then requests `ANTHROPIC_API_KEY`, `CLAUDE_AGENT_ID` and `CLAUDE_ENVIRONMENT_ID`. The Claude Console provides them, or the template's setup script yields the last two. The repository created from the template can then be customized with Claude:

```bash
git clone https://github.com/<your-account>/claude-research-analyst
cd claude-research-analyst
claude "retune the analyst's model and system prompt, then publish the new version"
```